**Telling an MCP client what kind of data it is receiving**

Because a read-only endpoint on a Model Context Protocol (MCP) server may send back text in one case, JSON in another and a binary file in a third, the client benefits from a hint about the format. That hint is the `mime_type` set on the endpoint, which MCP calls a resource. A JSON list of document IDs, for example, is labeled `application/json` in the MCP Python SDK:

```python
@mcp.resource(
    "docs://documents",
    mime_type="application/json"
)
```